The 1M context window, which lets Claude keep about one million tokens of a conversation in view at once, is not an admin portal setting in Claude for Government. Anthropic sets, for each model, whether that model offers it. What administrators do control is the **Allowed models** of each seat tier, which decides the models that members see in Claude Desktop.